At a regional newsroom, a headline-drafting tool on Claude Mythos 5.1 updates its style rules in the system prompt. Editors continuing live chats hit 400 errors right away, while the same saved chats submitted overnight in bulk finish without complaint.

Both results are expected. Changing `system` fails the prefix check, which compares what precedes each thinking block with what was there when Claude produced it. With the beta setting `prefix_mismatch_behavior` unset, five models with preserved thinking answer that failure with a 400 error: Claude Fable 5.2, Claude Mythos 5.2, Claude Mythos 5.1, Claude Opus 5.6, and Claude Sonnet 5.6.

The overnight job uses the Message Batches API, which is an exception. Batch items that leave the setting unset get no error, and the API can drop the failing blocks. To fix both paths, stop changing `system` and append new rules as a `role: "system"` entry in `messages`.